**Q: I'm auditing our beta header list for redundancy. We send both `mid-conversation-tool-changes-2026-07-01` and `inline-tools-2026-09-15`. Can one go, and will my message ordering need rework?**

You can drop `mid-conversation-tool-changes-2026-07-01`. On the Claude API, `inline-tools-2026-09-15` covers both kinds of mid-conversation tool change: by value, where a `tool_addition` block in a `role: "system"` message carries the full definition, and by reference, where the block points at a tool, such as one declared in `tools`. The July header does not need to accompany it.

Your ordering logic can stay as it is, since the placement rules are the same under either header. Keep any guard you have for paused turns: a tool change still may not come directly after a paused assistant turn.